# Worked example: reading a blind comparison from skill-creator

The blind comparator in skill-creator, a skill in Anthropic's claude-plugins-official GitHub repository, judges two outputs labeled A and B and writes its verdict to `<grading-dir>/comparison-N.json`. The skill's schemas reference calls this file `comparison.json` and gives a sample, whose illustrative values are followed here key by key.

**`winner` and `reasoning`.** The sample names `"A"` as winner. Its reasoning says that A "provides a complete solution with proper formatting and all required fields", whereas B lacks the date field and has formatting inconsistencies.

**`rubric`.** Both outputs are scored on the same six criteria, three grouped under `content` and three under `structure`. Output A's entry is:

```json
"A": {
  "content": {
    "correctness": 5,
    "completeness": 5,
    "accuracy": 4
  },
  "structure": {
    "organization": 4,
    "formatting": 5,
    "usability": 4
  },
  "content_score": 4.7,
  "structure_score": 4.3,
  "overall_score": 9.0
}
```

Output B receives 2.7 for `content_score`, 2.7 for `structure_score` and 5.4 for `overall_score`.

**`output_quality`.** Here each output has a `score` with lists of `strengths` and `weaknesses`. A scores 9 and has one weakness, "Minor style inconsistency in header". B scores 5, and its weaknesses are "Missing date field", "Formatting inconsistencies" and "Partial data extraction".

**`expectation_results`.** This key reports `passed`, `total`, `pass_rate` and `details` per output. A passes 4 of 5 for a `pass_rate` of 0.80, and B passes 3 of 5 for 0.60. Each entry in `details` pairs a `text` with a `passed` value, as in `{"text": "Output includes name", "passed": true}`.